**Q: I have an eval for my Claude app and a list of cost ideas. Can I just try them in whatever order seems promising?**

Keep to the fixed order. In an eval-driven cost-reduction search, where you lower cost while holding quality equal or better on your eval, each lever has its position for a reason: a step that runs late corrupts or wastes the steps that ran before it got its turn.

The sequence opens with Step 0, a health check on prompt caching. Suppose you skip it and compare model and effort settings first. If the cache turns out to have been broken, the costs you recorded were inaccurate, and those runs were wasted. Confirm that caching works before taking any cost measurement you plan to rely on.